**`--max-findings` for `/code-review`**

`--max-findings <n>|all` is an option that Claude Code 2.1.288 (October 2, 2026) added to the `/code-review` command. It takes a number or the word `all` and makes the review report more or fewer findings than the usual limit. The choice is sticky: it is reused until `--max-findings default` is passed.

```
/code-review --max-findings all
/code-review --max-findings default
```